**Links in the task folders: which ones does the SDK catch?**

A link inside `/task/uploads` that points beyond every upload root is caught, because upload paths are resolved through symlinks and rejected if the result is outside. A link that makes the download folder the same place as an upload folder, or nests one in the other, may go unnoticed. Overlap normally raises a configuration error, yet that test can miss symlinks, and you must rule them out yourself. This describes the browser toolset's shipped file policy (beta): `BetaLocalFilePolicy` in the Python SDK, `BetaNodeFilePolicy` in the TypeScript SDK.